**Self-check quiz: refused requests on the Claude API**

Answer each question before reading the solution below it.

**1. Match each term (refusal, fallback, fallback credit) to its role.**

*Solution.* The refusal is the response that comes back for a refused request. Fallback lets a different model take that request over. Fallback credit is what a retry redeems by using a refusal's credit token.

**2. A developer has confirmed that a certain model can take over a refused request. Is the model question settled?**

*Solution.* Only half of it. Passing a refused request to a fallback model raises two questions: which models can take it over, and what to change in the request when one does. The second still needs an answer.

**3. An application uses fast mode. May the developer guess the speed of a fallback attempt from the speed of the original request?**

*Solution.* Guessing is unnecessary. Documented rules state which speed a fallback attempt runs at, and what to set is given for each way of falling back. The developer looks up the setting for the way that the application uses.

**4. A refusal arrives with a category value that the team has not seen before. What can the team learn about it?**

*Solution.* The refusal category has values that each cover a defined scope. For any one value, Anthropic's reference says what it covers, which models return it, and how to handle it.

**5. Which two answers above depend on the model?**

*Solution.* Answers 2 and 4: eligibility to take over a request and the category values returned are both documented in terms of models.